**Remove Slack Channel: what can stay behind**

Remove Slack Channel, in the Claude Tag API (beta, Claude Enterprise organizations only), isn't a guarantee of complete erasure. Data that can remain includes:

- files on self-hosted runners
- workspace notes that Claude saved from the channel
- some restarted or expired sessions and their transcripts
- artifacts that a person now owns
- artifacts published before the channel got its current ID
- memory and other data of a channel shared across an Enterprise Grid